Support tickets say that Ingrid's research assistant tool stalls on one university's Model Context Protocol (MCP) server. Her logs show a bare "unauthorized" reply with no hint about where to sign in.

MCP proposal SEP-985 (created 2025-07-16) defined what a client does here. If a 401 Unauthorized response has no `WWW-Authenticate` header, or the header lacks the `resource_metadata` parameter, the client falls back to probing the MCP server:

```
GET /.well-known/oauth-protected-resource
```

When the probe succeeds, it returns the protected resource metadata, which holds the authorization server URL, and authorization can proceed. When no metadata is found there either, the client aborts or uses pre-configured values. Ingrid therefore adds the probe, plus a final branch that either stops or reads values configured in advance. SEP-985 is Final and kept as a historical record; the current MCP specification has the authoritative requirements.